This sample pattern consistency audit prompt for Claude Cowork asks Claude to survey existing filter designs, report owner and performance for each, and pick one to reuse:

```
Before I propose a new inline-filter pattern for the search results page, find every surface in our product using something similar (chips, segmented controls, dropdown filters, faceted sidebars). For each, show a screenshot or Figma link, note which team owns it and how it performed (engagement or conversion if we have it). Tell me which pattern to reuse and why.
```